# Four mistaken assumptions about Claude Tag domain entries

Domain entries are the allow and block rules that a Claude Tag Bundle holds for the hosts Claude contacts. They are managed through the Claude Tag API, a beta for Claude Enterprise organizations only. Each belief below sounds reasonable and is wrong.

**"Every service Claude calls needs an allow entry."** A service that takes a key or password gets a credential in the Bundle, and requests matched by that credential need no domain entry. Allow entries suit services that need no credential, such as a status API.

**"Allow and block are mirror images."** Their defaults cover different ground. An allow entry that names only hosts admits `GET`, `HEAD`, and `OPTIONS` on port 443. A block entry that names only hosts matches every port, method, and path. That wide match still leaves some routes open: opening a page with Claude's fetch tool is one way of reaching a host that a block entry doesn't stop.

**"A block in the workspace's Bundle settles the matter."** A channel's Bundle can allow a host that its workspace's Bundle blocks. Keeping a host blocked everywhere means checking every Bundle. Narrowing a block to part of a host is also less dependable, and it can break some tools.

**"The list of domain entries shows every host the Bundle allows."** In the Python SDK, this loop prints a Bundle's entries, newest first, and fetches further pages automatically:

```python
import anthropic

client = anthropic.Anthropic()

for domain in client.beta.organization.claude_tag.bundles.domains.list(
    "capp_011CZkZjLP1cWxj5EtMmdgbq"
):
    print(domain.id, domain.match.hosts)
```

Hosts that credentials allow don't appear in that output, so an audit also reads the Bundle's credentials.